An organization that routes Claude traffic through an LLM gateway, Amazon Bedrock, Vertex AI, or Microsoft Foundry can run the Claude for Outlook add-in without Claude accounts. One piece should be left out of its plans, though. With a third-party platform connection of this kind, there is no support for a connector that is otherwise able to send mail, messages, or invites apart from the add-in's own access. The unsupported piece is the Anthropic-hosted Microsoft 365 connector.